Tomás supports a remote design-review tool, and customers keep asking why sharp video works on one laptop and fails on another. He wants a single function that reports what a browser can do.

The Zoom plugin's Video SDK Web reference gives a complete HD detection flow in four steps: check for `SharedArrayBuffer` (required for HD), check system requirements, check feature requirements, and, after joining, query the media stream.

```javascript
async function checkHDCapability(client) {
  const sabAvailable = typeof SharedArrayBuffer === 'function';
  const compatibility = ZoomVideo.checkSystemRequirements();
  const features = ZoomVideo.checkFeatureRequirements();
  const stream = client.getMediaStream(); // after joining

  return {
    sharedArrayBuffer: sabAvailable,
    videoCompatible: compatibility.video,
    hdSupported: stream.isSupportHDVideo(),
    maxQuality: stream.getVideoMaxQuality(),
    maxRenderable: stream.getMaxRenderableVideos(),
    multipleVideos: stream.isSupportMultipleVideos(),
    virtualBackground: stream.isSupportVirtualBackground()
  };
}
```

Video compatibility comes from the `.video` property of the system check. The last step has to wait for the join, because `getMediaStream()` returns undefined before it.